The error code `organization_media_urls_disabled` signals an organization-level setting. It appears after an organization admin has turned off PDFs by URL in the Claude Console, and it is returned for a request that references a PDF by its URL. The PDF can still be given to Claude in another way: send it as base64 data in the request, or upload it with the Files API and reference it by `file_id`.